A managing director has read too many junior write-ups where the bad news sits in the last paragraph. Last month a seller's revenue figures differed between two pages of the same document, and nobody mentioned it. He wants screening notes that put such problems in plain view.

The `deal-screening` skill in the private-equity plugin of Anthropic's anthropics/financial-services repository gives Claude two instructions on this. The first is "Be direct about red flags. Don't bury concerns". The second is "If financials seem inconsistent or incomplete, flag it explicitly".

Risks also have set places in the skill's workflow. Obvious red flags are among the facts extracted in the first step, and the quick assessment includes a bear case of 2-3 bullets on key risks and concerns. The director remains responsible for verifying the output, as the repository states for all its users.